**The `/cost` endpoint compared with `/usage`**

The cost endpoint, `GET /v1/organizations/analytics/cost`, reports spend in USD as part of the Usage and Cost Analytics API, a beta feature of Claude Platform. It accepts every filter, dimension, and time bucket that `GET /v1/organizations/analytics/usage` accepts. Sorting differs between the two: on the cost endpoint, `order_by` takes `amount`, `list_amount`, or `time`, and `amount` is the default. `amount` is the cost after discounts and before credits, while `list_amount` is the cost at list prices.